Your application, not Anthropic, executes custom tools in Claude Managed Agents, so a passed permission check on one leaves the work still to be done. The agent emits an `agent.custom_tool_use` event, and your code reads the outcome, runs the tool if permitted and returns a `user.custom_tool_result` event. On this event type, `"allow"` in `evaluated_permission` hands the call to you and says nothing about it having executed.